**Q: Can someone paste a curl command for fetching one Claude Tag Bundle Target? Mostly unsure how the API key goes in.**

The key travels as a Bearer token in the `Authorization` header. Here is a call to Get Bundle Target, the beta Claude API endpoint that retrieves one Bundle's attachment to a Slack channel or workspace:

```bash
curl https://api.anthropic.com/v1/organizations/claude_tag/bundles/$BUNDLE_ID/targets/$TARGET_ID \
    -H 'anthropic-version: 2026-10-21' \
    -H 'anthropic-beta: experimental-claude-tag-2026-10-21' \
    -H "Authorization: Bearer $ANTHROPIC_API_KEY"
```

Set `BUNDLE_ID` to the Bundle's `capp_` identifier and `TARGET_ID` to the Bundle Target's `btgt_` identifier, not a Slack channel or workspace ID. `ANTHROPIC_API_KEY` holds your key.